**Finding the operation ID for a CRM read or import in Zoom Revenue Accelerator**

Reading CRM records and bulk importing them are separate operations in the Zoom Revenue Accelerator API, and each has its own operation ID (its identifier in the OpenAPI document). The Zoom plugin in anthropics/knowledge-work-plugins lists them as follows:

| Record type | Read (GET) | Bulk import (POST) |
|---|---|---|
| Accounts | `getCrmAccounts` | `bulkImportAccounts` |
| Contacts | `getCrmContacts` | `bulkImportContacts` |
| Deals | `getCrmDeals` | `bulkImportDeals` |
| Leads | `getCrmLeads` | `bulkImportLeads` |

The read names include `Crm`, while the import names do not.